**`build_vector_pipeline`: semantic recall for a Claude Managed Agent**

`build_vector_pipeline` is a Python function in the Claude Cookbook's MongoDB Atlas example for Claude Managed Agents. It returns an aggregation pipeline built on MongoDB's `$vectorSearch` stage, which finds the documents whose embedding is nearest the query vector. The stage also filters on the `status` field, and its `status_in` argument defaults to `DECIDED_STATUSES`, so only decided cases come back. A pending transaction can use it to find decided precedents.

```python
{
    "$vectorSearch": {
        "index": vector_index,
        "path": "embedding",
        "queryVector": qvec,
        "numCandidates": candidates or max(50, limit * 10),
        "limit": limit,
        "filter": {"status": {"$in": list(status_in)}},
    }
}
```